**If a continue request is rejected with a fingerprint mismatch, has my new message already been appended to the thread? And did the attempt consume tokens?**

No on both counts. With message threads (a Messages API beta, header `message-threads-2026-08-12`, that stores the conversation on the server), these five errors are returned before the model runs:

- `thread_not_found` (404)
- `thread_fingerprint_mismatch` (400)
- `thread_already_continued` (400)
- `thread_continue_in_flight` (400)
- `thread_unsupported_request` (400)

Because the model never started, no tokens are used and the thread is unchanged. For your `thread_fingerprint_mismatch`, the rejected message wasn't added, so you can put the fixed fields back as they were and send it again, or start a new thread.